Section 7.2 of the NIH/FDA clinical trial protocol template included with Anthropic's clinical-trial-protocol skill tells authors to note that participants may withdraw voluntarily from the study, or discontinue the study intervention, at any time. It pairs this with a direction to investigators: they "should seek to minimize participant discontinuation/withdrawal from study except for safety reasons."